AI Fluency for students, the Claude Academy course on responsible AI collaboration for learning, career planning, and academic success, offers a completion badge. After finishing the course, learners have the opportunity to take a final assessment and earn that badge.